**What happens when my hook approves or rewrites a tool call and then the tool's own permission check fails?**

Claude Code 2.1.323 changed both cases. If a `PreToolUse` hook returned "allow" and the tool's permission check then fails with an error, Claude Code decides the call as if no hook had answered, so the hook's "allow" no longer settles it. If the check fails on input that a `PermissionRequest` hook rewrote, Claude Code asks again. When there is nobody available to answer that second request, it refuses the call.